During code review at a startup that drafts long software design proposals, a new hire spots an unfamiliar line in the Claude API client and asks whether it can be deleted:

```
anthropic-beta: resumption-2026-10-08
```

It has to stay. The line is a beta header, which on Claude Platform is how a request gains access to experimental features and new model capabilities before they become part of the standard API. This value belongs to Resumable Messages, the beta feature that lets a long response pause with a resumption token and finish in a later request. The startup uses it with Claude Sonnet 5 so that a proposal that reaches its length limit continues instead of starting over.

The header is required for Resumable Messages. As a beta feature, it is provided under the company's agreement with Anthropic and the Beta Services section of the Service Specific Terms.